**Q: In the Ship Your First Managed Agent dashboard some tool calls say `sandbox` and others say `local`. I figured everything runs in the cloud with a managed agent, so are those just labels?**

They mark a real difference in where the call executes, so not everything runs in the cloud. A tool call marked `sandbox` runs in the agent's cloud container on Claude Managed Agents. A call marked `local` runs on your own laptop, inside the `handle_tool()` function. You can see both kinds in Part 1 of this Anthropic workshop: start a session, ask "What caused the checkout latency spike?", and watch the label on each tool call as the agent works.